Before every prospect call, Marcus, an account executive, pastes in account history and re-explains his company's selling steps to his AI assistant. He would rather explain it one time. Anthropic uses nearly this case to illustrate plugins in Cowork, where a plugin is a bundle of skills, connectors, slash commands, and sub-agents. In Anthropic's example, a sales plugin could connect Claude to a company's CRM (its customer relationship management system) and knowledge base, teach it the sales process, and provide commands for everything from prospect research to call follow-ups. The repetition ends because the user defines what goes in the plugin once, and Claude pulls from that context whenever it is relevant. Marcus would put the connections, the process, and the commands into one plugin.